**Where is the connector observability dashboard in Claude, and is it out yet?**

It is found in Claude under Directory in Organization settings. Anthropic made it available in public beta on June 8, 2026, the day it was announced. The dashboard shows how connectors published in Claude's directory perform across Claude product surfaces, covering adoption, errors and latency, and usage by product. Reaching it depends on your role: it requires Admin or Owner access on a Team or Enterprise plan. On Enterprise, an Owner can also delegate access through a custom role that has the Directory management or Libraries permission.